You ran a second version of your Claude app through an eval, yet the report from the claude-api skill's report builder has no trace of it and printed no message. Before looking anywhere else, check what the run's folder is called. The builder silently passes over folders with descriptive names like `variant_a` or `v1-better-prompt`. It recognizes exactly two forms: `baseline`, and `v<N>`, meaning the letter `v` followed by a number (`v1`, `v2`, ...). The descriptive wording belongs in the first line of `change.md` inside that folder.